**Seeing which credits are about to lapse**

Text such as "$5,000.00 expires on Mar 31, 2027" on the Claude for government Billing page means that $5,000.00 is the next amount of credit to expire and that March 31, 2027, in UTC, is the final day to use it. Organizations that can see their balance get this notice below it once an expiry is within 30 days. Its label is "Expiring next".